**Questions and Answers: Where Claude Context Editing Runs**

*What is context editing?*
It is a Claude Platform feature for selectively clearing content from a growing conversation, for example tool results that an agent no longer needs or thinking blocks from earlier turns.

*We deploy on Google Cloud. Does the management model matter?*
Both variants are covered. Claude Models on Google Cloud supports context editing in beta whether it is Anthropic managed or Google managed.

*What about AWS?*
Three options carry the beta: Amazon Bedrock, Amazon Bedrock (bedrock-runtime) and Claude Platform on AWS.

*Are there other platforms?*
Microsoft Foundry and the Claude API complete the list. On all seven, access is through the Messages API and the status is beta.

*Is it generally available on any model?*
No. It is in beta on every model, and the required beta header is `context-management-2025-06-27`.

*Is context editing HIPAA eligible?*
It is not. Calls to `/v1/messages` with `context_management` are listed as not eligible for HIPAA. They are eligible for zero data retention, subject to restrictions on Covered Models.

*Should context editing be the first tool for a long conversation?*
Usually server-side compaction comes first, as the primary strategy for most use cases. Context editing serves scenarios that call for finer control over which content gets cleared.